Sofia needs to add one rule to the script that filters her lab's agent traffic. Her plan is to open the live file in an editor during lunch, save it, and try it afterwards.

With Claude Code's self-hosted Agent Proxy, that puts untested code straight into service. The script is the request hook, the executable named `request` in the folder that `SELF_HOSTED_AGENT_PROXY_HOOKS_DIR` names, and the proxy runs `request` on each request. Install a new or changed hook where the running proxy doesn't use it yet. On a VM, that is a new root-owned hooks folder, with both the folder and the file 755 `root:root`. In Kubernetes, it is a new ConfigMap marked `immutable: true`. Sofia then reads and tests the hook there, and only afterwards points the proxy at it and restarts.